**I copied our values file from another tunnel's install and changed a few lines. Setup now stops at `Each tunnel has its own domain`. Which line did I miss?**

Check two values, the tunnel ID and the tunnel domain. Open your Claude Enterprise MCP tunnel's page from **Organization settings > Tunnels** in claude.ai (an Owner has access) and compare both with your configuration. On Helm they are `tunnel.id` and `tunnel.domain`, and on Docker Compose they are `TUNNEL_ID` and `TUNNEL_DOMAIN` in `.env`. Correct whichever is wrong, then run setup again.

If both already match the page, setup stored a wrong value. In that case, follow the procedure for correcting a wrong tunnel domain or ID.